No pages, no search hits: that is all a garden-center chain gets when its agent tries to check seed prices at other nurseries. The developer confirms that `web_search` and `web_fetch` are both enabled on the Claude Managed Agents agent, then looks at how the environment was created in Python:

```python
environment = client.beta.environments.create(
    name="my-dev-env",
    config={
        "type": "cloud",
        "networking": {"type": "limited", "allow_package_managers": True, "allow_mcp_servers": True},
    },
)
```

This configuration explains the symptom. With `limited` networking, the web tools can reach only hosts listed in `allowed_hosts`, and this environment lists none, so they return no page and no search result. The fix is to put the nurseries' sites in `allowed_hosts`. One side effect comes with it: a host listed there becomes reachable from the agent's sandbox as well as from the two web tools.